Source identities label the job of each session that Anthropic opens through an IAM role in the Terraform setup for a Claude Enterprise Frontier Safeguards (EFS) S3 bucket. For retained data, they are fixed per role:

- ingest: `anthropic-efs-ingest`
- read: `anthropic-efs-read`
- media-erasure: `anthropic-efs-purge`
- verify: `anthropic-efs-verify`
- maintenance: `anthropic-efs-maint-manifest`, `anthropic-efs-maint-rewrite`, `anthropic-efs-maint-reclaim` and `anthropic-efs-maint-backstop`

Turn on CloudTrail data events for the bucket, and every delete that a role makes is recorded with the role and its source identity. Those events don't cover lifecycle expiry.